**Freeze everything else, vary three things**

During one stage of a Claude API latency comparison, all levers but three keep the values that the current setup uses. The three that move are the model, its effort level and its thinking setting, and they move together. Larger models are candidates alongside smaller ones, since size alone doesn't settle the result: a smaller model at high effort may lose on both axes to a bigger one at low effort, or win on both. This stage of a measured latency search is the model x effort x thinking sweep.